**Which of these five do we have to build?**

A youth football league's admin assistant has five jobs: a slide deck for the parents' evening, a fixtures spreadsheet, a letter as a Word document, a PDF of the rules, and match reports in the league's own peculiar format. The developer wants to know how much must be written from scratch.

Agent Skills on Claude Platform are reusable packages of instructions, metadata and optional scripts that Claude uses automatically when relevant. They come from two places.

Anthropic's pre-built Agent Skills cover PowerPoint, Excel, Word and PDF files, which lines up with the first four jobs.

Custom Skills are ones you write and upload to your workspace. The match-report format is the league's own, so the developer writes that one as a Custom Skill and uploads it.